Before any events are collected for an equity research calendar, its scope has to be fixed. Which companies are tracked, by ticker or by name? What is the sector or industry focus? Should Fed meetings, economic data and regulatory deadlines appear as macro events? Does the horizon run for the next 2 weeks, a month or a quarter? Answering these is Step 1, "Define Coverage Universe", of the `catalyst-calendar` skill in Anthropic's anthropics/financial-services repository.